`/mcp` is the command to run in a Claude Code session to confirm that a plugin's MCP server loaded. Load the plugin first, for example with `/reload-plugins` in a running session or by starting a new one. A server named `db` that is declared by a plugin named `my-plugin` then appears in the `/mcp` list as `plugin:my-plugin:db`.